Anthropic's customer-escalation skill, in the customer-support plugin of the anthropics/knowledge-work-plugins repository, uses three severity levels as shorthand. Critical means production is down, data is at risk, there is a security breach, or multiple high-value customers are affected, and it needs immediate attention. High means major functionality is broken, a key customer is blocked or an SLA (service level agreement) is at risk, and it needs same-day attention. Medium means a significant issue with a workaround, with important but not urgent business impact, and it needs attention this week.